Thread participation is the mode of Claude in Slack, Anthropic's Slack workspace integration from October 1, 2025, in which Claude joins an existing Slack thread. Any thread will do: the user adds Claude by mentioning @Claude. Claude then drafts a response based on the context of that conversation, and the user can review the draft before sharing it.